The Sandstone connector can let Claude write to Sandstone as well as read from it, subject to one condition. If the user allows it when connecting, Claude can create and update requests, tasks and comments on that user's behalf. Sandstone is a system for legal departments, and its connector is listed on the Claude marketplace.